Clearing a case means reporting to Anthropic that the flagged messages, viewed together, showed no violation. No category has been confirmed in that situation, so none is listed. Code that always builds a category list can pass an empty one, and code that doesn't can skip the field. In the Safety Cases API (beta), the overall answer goes in `determination` as `no_violation`, and the list in question is `policy_categories`. Be sure of the finding first, since the Safety Case closes on this response and there is no changing it.

```json
{
  "determination": "no_violation",
  "policy_categories": []
}
```